Indexing a city's historical photo collection has kept one agent busy in a single, very long conversation, and its captions exist only in the sandbox. The archive's developer wants to return to a much older version on Kubernetes this afternoon.

If that version is self-hosted Claude Managed Agents 0.16.x or earlier, two things can go wrong. A Claude Haiku 4.5 session with more than 200,000 tokens of history ends permanently at its next turn on those releases. Separately, sessions can lose files when the old release starts.

So the preparation comes first. The developer lets the Claude Haiku 4.5 session finish any needed task while 0.20.0 still runs, and copies the captions out before redeploying. Counting on a later rescue won't work here, because lost files can be recovered only on Docker Compose.